**Never heard of DPoP until it showed up on my Okta service app. Does it affect Anthropic's federation example?**

It can. DPoP stands for Demonstrating Proof of Possession, and it is a requirement that can be set on an Okta application. Anthropic's example of Workload Identity Federation with Okta, in which a workload fetches a JWT through `client_credentials` and exchanges it for a short-lived Claude API token, might need that requirement disabled on the application in order to work.

Note the "might": switching it off is not always necessary, and it concerns the example. Your production setup still has to meet your organization's security requirements, so check against those before carrying the change over.